**`*.example.com` as a Claude Tag host**

`*.example.com` is the wildcard form for an item in `hosts`, the list of hosts in a Claude Tag domain entry's `match`. It matches every host under `example.com` at any depth, so both `eu.example.com` and `api.eu.example.com` fit, but `example.com` itself doesn't. The plain form `example.com` matches that one host and none of its subdomains. Neither form may include a scheme, a port or a path. These rules come from the Claude Tag API, which is a beta restricted to Claude Enterprise organizations.